**Q: I figured Anthropic's lesson plan skill would offer to print my word cards and sorting mats afterward as an extra. Is that what the printing offer is for?**

It isn't. In `k12-lesson-plan-creation`, anything whose content the lesson wrote, such as word cards, a source excerpt or a sorting mat with the lesson's categories, already ships with the package. The offer applies when the lesson's Materials list names equipment the classroom has that a paper version can stand in for: coins, blocks, dice, a hundred chart. In that case Claude leads its closing message with a bolded offer, as in the skill's example: "**This lesson uses base-ten blocks — want me to make a printable set in case yours are short?**"